Filling out an existing three-statement financial template while keeping its formulas intact calls for a fixed order of work: study the template's architecture first, then enter data without breaking formulas, then validate those formulas, then check quality sheet by sheet. These are Steps 1 through 4 of the template completion guidance in 3-statement-model, a skill for Claude that ships in the model-builder plugin of the anthropics/financial-services repository that Anthropic publishes on GitHub.